A small fabrication shop has never set up a library of quality documents. When a welded frame fails inspection, the quality manager wants to know whether it has happened before, and there is nothing to look through.

For this case the `ncr-writeup` skill in Anthropic's Claude for Manufacturing plugin has its own answer. If there is no quality document library, or it holds nothing for this part, the skill tells Claude to say "no searchable history available" and never to say nothing. The value `no_searchable_history` is kept separate on purpose from `first_occurrence`, which means a search was made and found nothing. Following the plugin's shared `absent-is-not-zero.md` file, the skill reasons that silence reads as "no recurrence." That is a far stronger claim than the evidence supports, and the skill calls it exactly the wrong thing to tell a quality manager.